A treasury manager wants a single gap closed once and does not want to retype the wallet, asset and amount by hand. On the dashboard produced by the tres-recon-gaps skill, part of the TRES Finance plugin for Claude Code, the "↳ Plug" button on that row copies a one-line prompt for a one-time plug. It follows this template:

```
Please plug the reconciliation gap for wallet "<name>" (<short-address>), asset <symbol> on <platform>. Direction: <INFLOW/OUTFLOW>, amount: <amount> (<$fiat>).
```

The line carries the wallet's name and short address, the asset symbol, the platform, the direction (INFLOW or OUTFLOW), and the amount with its fiat value. Because the prompt is fully self-contained, the manager pastes it into the Claude chat as it stands and Claude handles the rest.